**Troubleshooting: a plugin can't be found or added to a Claude Tag Bundle**

These entries cover the Claude Tag API, which is in beta and open only to Claude Enterprise organizations. A Bundle, identified by a `capp_` ID, loads plugins into Claude's sessions in Slack. Adding a plugin requires its `plugin_` ID.

**Your script can't list your organization's plugins.**
Check the scopes on the Enterprise Admin API key in `ANTHROPIC_API_KEY`. Finding your organization's plugin IDs takes `read:plugins`, which is separate from `read:claude_tag` (reading a Bundle's plugins) and `write:claude_tag` (changing them). With the right scope, list plugins through the Plugins API filtered by `owner_type=organization` and take the `id` you need.

**The plugin appears nowhere in the Plugins API results.**
If Anthropic published it, the Plugins API doesn't list it. Read the plugins of a Bundle that should run it, add it to that Bundle in claude.ai, and read again. The newly listed ID is the one you want, and you can reuse it with other Bundles.

**The ID is right, but the API refuses the update.**
The API rejects plugins that don't meet the conditions for adding plugins. Compare the plugin against those conditions in the Claude Tag Bundle rules and limits.

**The plugin was in the Bundle until someone removed it, and it won't go back.**
Some removed plugins can't be restored through the API. A plugin limited to a group of members is one example.

**No plugin can be added at all.**
Your organization might have restricted changes, a category that includes organizations that store data outside the US. Such organizations might be unable to add back any plugin they remove.